Sofia copied her startup code from a project she wrote earlier. It compiles without complaint and older apps connect happily, but a client speaking the newer protocol revision gets nowhere with her weather server.

The cause is how the Model Context Protocol (MCP) server is wired. In the TypeScript SDK, connecting a transport by hand still compiles, but a server started this way serves only 2025-era clients:

```typescript
server.connect(new StdioServerTransport())
```

The replacement is `serveStdio`, which also runs over stdio (standard input and output) and serves both 2026-07-28 clients and 2025-era clients:

```typescript
serveStdio(buildServer, {
  onerror: (error) => {
    console.error("Weather MCP Server error:", error);
  },
});
```

To switch, Sofia moves the creation of her `McpServer` and her tool registrations into `buildServer()`, a factory function that returns a fresh instance on each call, and deletes the manual `server.connect` line.